**Virtual display: step one for the computer use tool**

A virtual display is one of two ways to give Claude Platform's computer use tool a screen to interact with. You create it yourself, typically with Xvfb (X Virtual Framebuffer) or similar technology. The alternative is connecting to a display that already exists. Since `computer_toolset_20260801` is a client toolset whose calls your application runs in an environment you control, preparing the display comes first, ahead of the action handlers, tool-call processing and agent loop.